**One model family or many vendors: how Humach decided**

Humach, a customer experience (CX) solutions provider, had access to various large language models through Amazon Bedrock. Together with its implementation partner Innovative Solutions, it chose Claude in Amazon Bedrock. The Claude customer case study on Humach gives four reasons, and each answers a different selection question.

| Question | Reason | What the two companies found |
|---|---|---|
| Can one choice cover many jobs? | Versatility | Claude handled multiple use cases within a single model family. |
| How good is the output? | Accuracy | Responsiveness and output quality were better than those of other models. |
| Does it fit the current stack? | Integration | Availability in Amazon Bedrock simplified deployment and management and fit Humach's existing AWS infrastructure. |
| What does it take to build and run? | Cost-effectiveness | One model family for multiple tasks avoided integrating disparate solutions, saving time and resources. |

The accuracy finding is the case study's account of this selection, and it names neither a Claude model version nor the models compared.

Versatility was a significant advantage because of a priority voiced by Kelly Uhlrich, Humach's COO. Uhlrich stressed the importance of a unified solution for customer experience management that does not rely on multiple vendors.

The range of jobs is visible in mAI Pilot, Humach's platform. Powered by Claude in Amazon Bedrock, it includes five AI functions: Digital Voice Agent, Live Agent Assistance, Custom Language Models (CLMs), Sentiment Analysis and Content Classification.